A revoked certificate authority (CA) on a Claude Enterprise MCP tunnel is replaced with the usual procedure for whatever you supplied at deployment, with three adjustments. If a connect token leaked, deploy the new token before anything else. Leave out the step that revokes the old CA. Where the procedure uses a setup token, an Owner still revokes that token, and on Helm you still delete the `tunnel-setup` Secret.